**Self-test: Okta authorization servers in Claude API federation**

These exercises cover Workload Identity Federation (WIF), in which a workload swaps an Okta-issued token for a short-lived Claude API access token.

**1. Your Okta domain is `acme` and you use the built-in default server. What is the issuer URL?**
It is `https://acme.okta.com/oauth2/default`. The general form is `https://<your-domain>.okta.com/oauth2/<auth-server-id>`.

**2. Write the Anthropic federation issuer for a custom server with ID `aus1a2b3c4d5e6f7g8h9`.**

```json
{
  "name": "okta-prod",
  "issuer_url": "https://acme.okta.com/oauth2/aus1a2b3c4d5e6f7g8h9",
  "jwks": { "type": "discovery" }
}
```

**3. That issuer lists no keys. How does Anthropic find them?**
In discovery mode, Anthropic loads Okta's `.well-known/openid-configuration` document, reads the `jwks_uri` advertised in it, and fetches the JSON Web Key Set (JWKS) from that address.

**4. Which Okta feature must be on before custom authorization servers can be used?**
The Okta organization needs API Access Management enabled.

**5. Name the other prerequisites.**
You need permission in the Claude Console to create service accounts, federation issuers and federation rules. The workload also has to be able to request a token from Okta's `/v1/token` endpoint and reach `api.anthropic.com`.

**6. A service app sends a `client_credentials` request with no granted scope. What happens?**
Okta rejects the request. The custom authorization server must define at least one scope that the app can request, such as `anthropic.access`.

**7. The scope exists. What else does the server need for the app to request it?**
It needs an access policy containing at least one rule that allows the service app to request that scope.